**Q: I added an allow rule for `AskUserQuestion`, yet Claude Code still denies it in `dontAsk` mode. Bug? What else gets denied like this?**

It's intended. `dontAsk` mode denies the built-in `AskUserQuestion` tool even if your allow rules match it. The mode also denies these calls where you'd otherwise see a prompt:

- Calls that match your explicit `ask` rules.
- Connector tools your organization set to `ask`, in sessions where that setting reaches Claude Code.
- MCP tools marked `_meta["anthropic/requiresUserInteraction"]`, because their approval card needs an answer that `dontAsk` can't collect.

An `ask` rule that prompts you in other modes therefore results in a denial once you run in `dontAsk`.